**`runSessionStoreConformance` (TypeScript Claude Agent SDK)**

`runSessionStoreConformance` runs the conformance suite against a custom `SessionStore`, an adapter that mirrors session transcripts to external storage. Import it from `@anthropic-ai/claude-agent-sdk/testing` and call it in a test file. Its first argument is a function that returns an empty store, and its second is an object holding the `test` function from your test runner. The function requires Agent SDK v0.3.345 or later.

```typescript
import { runSessionStoreConformance } from "@anthropic-ai/claude-agent-sdk/testing";

// MyStore is your adapter; test comes from your test runner
runSessionStoreConformance(() => new MyStore(), { test });
```